**`--permission-prompt-tool` and plan mode in `claude -p` resumes**

`--permission-prompt-tool` is required for `claude -p --resume` or `claude -p --continue` to bring a Claude Code session that ended in plan mode back in plan mode. Pass it without `--permission-prompts none`, so that Claude Code can present the plan for approval. All of these must hold as well:

- `permissions.denyInsteadOfPrompting` isn't on.
- You pass none of `--permission-mode`, `--dangerously-skip-permissions` or `--fork-session`.
- The run isn't started through channels.
- No deny rule removes the `ExitPlanMode` tool.

This restoration needs Claude Code v2.1.246 or later. Otherwise the run starts in the mode a new `claude -p` run would use.